**Why was my plugin upload rejected even though it's small?**

*Q: I build plugins for my team and upload them in Claude Desktop on third-party (3P). Since our admin enabled skill scanning, one tiny plugin keeps getting refused. What besides size can cause that?*

In Claude Desktop 20.10192.0 or later with scanning on, four kinds of content stop an uploaded plugin from being saved:

- a file of an unknown kind that isn't UTF-8 text
- a `.zip` file inside the upload
- a `.git` folder
- a file that the scan doesn't read, when `plugin.json` names it as something Claude Code loads, such as hooks

For the last case, compare what `plugin.json` points to with the files in the plugin. Claude Desktop also states its reason when it refuses the upload.